A script whose code has finished running can still have a tool call without a result. In Claude Managed Agents with the async tools beta, where agents call tools through such scripts, that script isn't done yet: unless the server ends it, it lasts until its code is complete and every call has a result. The term for this state is "open", and the same word applies to any call still lacking its result.